Final delivery of an initiation report involves two files packaged together, a Word report and an Excel model. The naming patterns are:

```
[Company]_Initiation_Report_[Date].docx
[Company]_Financial_Model_[Date].xlsx
```

The first is the primary deliverable, illustrated by the sample name `Tesla_Initiation_Report_2024-10-27.docx`. The second was built in Task 2 and plays a supporting role. These are the output files of Task 5, Report Assembly, in the initiating-coverage skill of Anthropic's anthropics/financial-services GitHub repository.